When a task means writing identical code over and over, that code belongs in a skill as a stored script. PDF rotation is such a task: each request like "Help me rotate this PDF" calls for the same code, so saving it once as `scripts/rotate_pdf.py` is worthwhile. This reasoning is the script example in Step 2, planning reusable contents, of the plugin-dev plugin's skill-creator guide for building Claude skills, where the hypothetical skill is named `pdf-editor`.